A developer building a recipe-planning app in Go has come from another client library where every response field was a pointer. Out of habit, she writes `if res.Name != nil` checks around the Claude API response, and the compiler rejects them.

The Anthropic Go SDK (`github.com/anthropics/anthropic-sdk-go/v2`) doesn't use pointers or wrapper types in response structs. Every field is an ordinary value, such as a `string` or an `int`, so she reads it directly. Information about each property lives in a special field named `JSON`, whose entries are `respjson.Field` values. This illustrative struct shows the layout:

```go
type Animal struct {
	Name   string `json:"name" api:"nullable"`
	Owners int    `json:"owners"`
	JSON   struct {
		Name        respjson.Field
		Owners      respjson.Field
		ExtraFields map[string]respjson.Field
	} `json:"-"`
}
```

She reads `res.Name` for the value and consults `res.JSON.Name` when she needs metadata about that property.